**Question:** We build every customer space from a template and rely on custom properties. I believe the Valuecase App has dedicated tools for both templates and properties. True?

**Answer:** True. The Valuecase App on the Claude marketplace lists three such tools:

```
get_template
get_template_space_properties
list_space_properties
```

By their names, `get_template` retrieves a template, `get_template_space_properties` retrieves the space properties tied to a template, and `list_space_properties` lists space properties. They fit the listing's description of Valuecase MCP, the connection between Claude and a Valuecase workspace, which says you can spin up personalised spaces from templates, set custom properties, and filter your Spaces without switching tools.